**My agent will need access to a few thousand internal tools. Is that even possible with the Claude Agent SDK, or do I have to pick a small subset?**

You don't have to pick a subset. The Claude Agent SDK has a feature called tool search that lets one agent work with hundreds or thousands of tools, with a maximum of 10,000 in the catalog. Without it, every tool definition is placed in the context window at the start. With it, tools are discovered on demand: the agent searches your tool catalog and loads only the ones that the current task needs. Tool search is on by default, although the SDK falls back to upfront loading on some older models and on certain platforms, such as Microsoft Foundry deployments hosted on Azure.